**Raising `NUDGE_TURN` to 3 for mixed workloads**

`NUDGE_TURN` is the application constant that picks the assistant turn before which an executor model is reminded to call Claude's beta advisor tool. Because the reminder increases the call rate, it can send trivially simple tasks into a consult they never needed. When a workload blends simple and complex tasks, consider this Python setting in place of the default of 2:

```python
NUDGE_TURN = 3
```

Two-turn tasks then finish before the reminder fires. The other option is to gate the reminder on a task-complexity signal that your application already computes.